**Moving an MCP server off ad-hoc base64 instructions**

Authors of Model Context Protocol (MCP) servers that presently tell users to provide files as base64 through ad-hoc instructions are the intended readers of a migration guide. That guide is scoped alongside specification text explaining how file inputs are declared. Both items belong to the documentation work that the charter assigns to the MCP File Uploads Working Group.